A pub-quiz host's app drafts a "this year in review" round from the model's own memory, with nothing pasted in. It runs on Claude Sonnet 5.5, and the developer wants the round to reach into September 2026.

The number to compare is the reliable knowledge cutoff, the date through which a model's knowledge is most extensive and reliable. For Claude Sonnet 5.5 it is June 2026, and its training data cutoff is June 2026 too, so September lies beyond both. Switching to Claude Fable 5.2 or Claude Haiku 5.5 would not extend the range, as both share the June 2026 reliable cutoff. Claude Sonnet 5.6 and Claude Opus 5.6 reach October 2026. Of those two, Claude Sonnet 5.6 keeps the $2 / $10 input / output price per million tokens that the app already pays.